**I'm planning a lot of work around my Claude subscription. Can I count on today's usage limits staying fixed?**

No, Claude's usage limits can change. Anthropic may adjust them at its discretion in order to manage capacity and to ensure fair access for all users. The adjustments could take the form of weekly and monthly caps, for example, or limits on the use of models and features. Anthropic also doesn't guarantee uninterrupted service. A usage limit, the budget for how much you can interact with Claude over a period of time, is therefore adjustable. Settings > Usage shows your current session usage and your next weekly reset time.